**Where Claude Opus 5 is available**

Claude Opus 5 is offered on five platforms: the Claude API, Claude in Amazon Bedrock, Claude Platform on AWS, Claude Models on Google Cloud (Google managed), and Claude in Microsoft Foundry. Dreams, a feature in research preview, added support for Claude Opus 5 on August 1, 2026.